**`disableRemotePreviewScripts` in the Claude desktop app**

`disableRemotePreviewScripts` is a setting available only in managed settings, which an organization deploys. It stops scripts from running when someone opens an HTML file in an SSH or WSL session in the Claude desktop app. With `true`, the Browser pane's HTML previews run no scripts (Claude Desktop v5.1231.0 or later), and the **Files** pane opens those sessions' HTML files as code (v7.37095.0 or later). External browsing in the Browser pane is not changed.

```json
{
  "disableRemotePreviewScripts": true
}
```